**`fallback` blocks and the content that precedes them**

A `fallback` block in the Claude API's beta Messages endpoint marks the boundary between content produced before and after a fallback hop. An assistant turn containing such blocks is not sent back whole: some of the blocks that come before the turn's final `fallback` block must be left out. If one of the blocks you leave out is a `tool_use` block, do not send a `tool_result` for it. Anthropic's refusals and fallback guide explains which blocks to keep.